Teams that prefer to keep agent expertise next to their code can store skills in the codebase itself. In Claude Managed Agents, this works by mounting the repository on a session as a `github_repository` resource. As the session begins, the platform looks through the repository for skills and offers each one it discovers to the agent. The location it scans is the `.claude/skills` directory at the repository's root.